**Where do I record which eval cases are train and which are test? Can I reshuffle between rounds?**

Don't reshuffle. When hill-climbing a Claude-powered app (changing it and rerunning a fixed eval round after round), fix the split once and leave it unchanged. Record the case IDs in `_state.json`, the loop's state file, exactly as they appear in the `prompt_id` field of `baseline/results.jsonl`, the results of the unmodified app's run. Copy them from there and not from your original case list. A runner that sanitizes ids for use in file paths keys its rows on the sanitized form, so the originals may not match the rows.